A fitness app's crash appears on the release branch, yet the agent sent to investigate keeps reading code from the main line of development. The engineer has been opening each conversation by asking the agent to switch versions first.

Claude Managed Agents (beta) lets the session start on the right version. The `github_repository` session resource, which clones a repo into the container before the agent runs, has an optional `checkout` field. It takes either `{type: "branch", name: "..."}` or `{type: "commit", sha: "..."}`. Left out, it defaults to the repository's default branch, which explains the symptom.

In Python, the entry for `resources` in `client.beta.sessions.create()`:

```python
{
    "type": "github_repository",
    "url": "https://github.com/owner/repo",
    "authorization_token": os.environ["GITHUB_TOKEN"],
    "checkout": {"type": "branch", "name": "release"},
}
```

To pin one exact revision, use `{"type": "commit", "sha": commit_sha}`, where `commit_sha` holds the commit hash.